**Input actions in Claude Code's `Chat` context**

The `Chat` keybinding context is Claude Code's main chat input area. Its input actions and default keys include:

- `chat:submit` (Enter) submits the message.
- `chat:newline` (Ctrl+J) inserts a newline without submitting.
- `chat:cancel` (Escape) cancels the current input.
- `chat:undo` (Ctrl+_ or Ctrl+Shift+-) undoes the last action.
- `chat:stash` (Ctrl+S) stashes the current prompt.
- `chat:externalEditor` (Ctrl+G or Ctrl+X Ctrl+E) opens an external editor.

The dispatch input in agent view follows the single-keystroke bindings of `chat:externalEditor` too.